An appliance retailer keeps its help articles in a system outside Zoom, and writers revise them every week. The customer chatbot, which runs on Zoom Virtual Agent, should draw on that material. The documentation manager asks an engineer how to bring the articles over without copying them by hand.

The engineer finds the Virtual Agent Knowledge Base Sync Pipeline in the `zoom-general` skill, the cross-product reference of the partner-built Zoom plugin in Anthropic's knowledge-work-plugins repository. This use case syncs external knowledge content into Zoom Virtual Agent by one of two methods: web sync or custom API connectors.

It needs three plugin skills, none marked optional: `virtual-agent`, `zoom-rest-api` and `zoom-oauth`. To automate ingestion, the engineer chooses between a web sync strategy and a custom API connector, using the linked guide `use-cases/virtual-agent-knowledge-base-sync-pipeline.md`.